Jonas, a mobile developer at a large retailer, tries to change models in the middle of a task and is refused. The message contains this text:

```text
so organization-managed PreModelSwitch hooks could not be checked
```

PreModelSwitch hooks are checks that a user or organization configures in Claude Code. They run before a requested model switch applies and can block it or ask for confirmation. Claude Code versions before v2.1.323 could refuse a switch with the message Jonas saw, and the fix is to update Claude Code:

```bash
claude update
```

After updating, he can switch models even if a managed plugin or its hooks fail to load. In that case the plugin's PreModelSwitch hooks don't run, so a switch they would have blocked can go ahead. Other PreModelSwitch hooks that loaded still run and can block it.